**Choosing between an enforced dollar cap and token guidance**

If you need a platform-enforced dollar ceiling on one agent session, with the amount given in cents ("500" is $5), the feature is the session budget, in beta on Claude Managed Agents. That ceiling is unavailable on the Messages API. A Messages API developer instead has an advisory allowance measured in tokens, which the model draws on to self-regulate over a single agentic loop. This advisory allowance is called a task budget.